**Q: I added an allowlist of plugin marketplaces to our repo's `.claude/settings.json` so everyone on the project is restricted. That should work, right?**

Not in that file. The Claude Code key for this job is `strictKnownMarketplaces`, which allowlists the marketplace sources that users can add and install plugins from. Its scope is managed only, so it has to be part of the managed settings that your organization deploys. The project file `.claude/settings.json` is outside its scope, and so are the user file `~/.claude/settings.json` and the local file `.claude/settings.local.json`. To restrict where your developers get plugins, ask whoever deploys Claude Code's managed settings to put `strictKnownMarketplaces` there.